A graduate student's automated run has proved its target and announced that it now aims at something more significant. She looks for the file that marks the finish and finds none. That is the intended behavior of `/math-proof:siege`, a skill in the math-proof plugin for Claude Code. Once the [GOAL] claim, the run's headline statement, is established, the judge sub-agent either concludes or raises the goal, never both in one step. Concluding means writing `DIR/round{r}_DONE.md`, where DIR is the run directory and r the round number. A step that raises the goal writes no DONE file, because a raised goal is settled by a wave of queries, not by concluding. Concluding comes after the audit wave where the audit rule applies, but a raise need not wait for the audits.